An error `tool_result` is the correct reply when a call arrives for a computer use or browser use member tool that your application has switched off. Claude isn't given that member among its tools, but the handler should still cover the case where the name shows up. In the Claude Messages API, the switch is the member's `enabled` field inside the client toolset's `configs`.